The hillclimb renderer, which turns `state.json` into `report.html`, calculates every aggregate in its UI at render time. Its input for these calculations is `examples[].results`, the map from variant id to rep results on each eval example. As a consequence, a figure displayed as `% (n/N)` always agrees with the rows listed in the report. The agreement also holds when a split filter (`train`, `val` or `test`) or a tag filter narrows the rows on display.